**Q: What's nested inside `match` and `target` when the federation rule comes back?**

In the response of the Claude API's Create Federation Rule endpoint (`POST /v1/organizations/federation_rules`), `match` has four fields: `audience`, `claims`, `condition` and `subject_prefix`. The `target` object has three: `service_account_id`, `type` and `service_account_name`. With placeholder values, the shape is:

```json
"match": {
  "audience": "audience",
  "claims": {"foo": "string"},
  "condition": "condition",
  "subject_prefix": "subject_prefix"
},
"target": {
  "service_account_id": "svac_01SDCCSbTxrXDpWc1phhtcfK",
  "type": "service_account",
  "service_account_name": "service_account_name"
}
```

`match` lists the conditions that the verified JWT must satisfy, and all populated matcher fields must pass. For `target`, check `type` before reading the other fields. `service_account_name` is the account's display name at read time and is ignored on writes.